**`stop_details` in Messages API responses**

`stop_details` is an object in a Claude Messages API response that accompanies `stop_reason`. When the stop reason is `refusal`, meaning that Claude declined to respond, `stop_details` identifies the policy category that triggered it. For every other stop reason, such as `end_turn`, the field is `null`. One exception applies: if the request enables Resumable Messages, which are in beta, every response has `stop_details`, and its `type` repeats the value of `stop_reason`.